An engineer is testing ideas for a shell script that drafts release notes with Claude. He copies a cURL example from the Claude docs and notices that it runs a command called `ant` in the middle of a header. He wants to authenticate with the key he already has.

That example uses CLI sign-in: it fills the header with the access token printed by `ant auth print-credentials`. The header looks like this:

```
Authorization: Bearer $(ant auth print-credentials --access-token)
```

To run it with a Developer API key, the secret made in the Claude Console, he first sets the `ANTHROPIC_API_KEY` environment variable to the key. He then swaps the header for this one:

```
Authorization: Bearer $ANTHROPIC_API_KEY
```

If his key is scoped to the organization and not to a single workspace, the request also needs an `anthropic-workspace-id` header naming a workspace.